# How to Build a searchset Bundle in Python

These steps follow the Python example in the pagination reference of the fhir-developer skill, which ships in Anthropic's Claude for Healthcare plugin (repository anthropics/healthcare). The goal is a FHIR search response: a Bundle resource that wraps one page of Patient results.

**1. Declare the handler.** The async function `search_patients` accepts `name`, `_count` (results per page, default 10) and `_offset` (starting index, default 0).

```python
@app.get("/Patient")
async def search_patients(
    name: str = None,
    _count: int = 10,
    _offset: int = 0
):
```

**2. Fetch one row too many.** Asking for `_count + 1` rows reveals whether more results exist. If the extra row arrives, `has_more` is true. Then cut the list back to the requested count.

```python
    results = db.query_patients(name=name, limit=_count + 1, offset=_offset)
    has_more = len(results) > _count
    results = results[:_count]
```

**3. Prepare the links.** Set `base_url = f"{BASE_URL}/Patient"` and build `links`, a list of objects that each hold a `relation` and a `url`.

**4. Return the Bundle.**

```python
    return {
        "resourceType": "Bundle",
        "type": "searchset",
        "total": db.count_patients(name=name),
        "link": links,
        "entry": [
            {"fullUrl": f"{base_url}/{p['id']}", "resource": p, "search": {"mode": "match"}}
            for p in results
        ]
    }
```

The response has `resourceType` set to `Bundle`, `type` set to `searchset`, and the fields `total`, `link` and `entry`. The value of `total` comes from its own count query, `db.count_patients(name=name)`, not from the number of rows on the page. Every patient becomes one `entry` item made of a `fullUrl`, the `resource` and a `search` object whose `mode` is `match`.